A fund administrator has been handed a spreadsheet request: holdings as they were recorded at each past data collection, with the time of each one, in both token and dollar terms. She needs to know which export carries that and how the workbook is laid out.

The report catalog in the tres-report-advisor skill, part of the TRES Finance plugin for Claude Code, points to Asset Balances - Archives, a Balance Reports export with API type `ARCHIVED_BALANCES`. The workbook has four tabs: Fiat Value Summary, Amount Summary By Application, Amount Summary and raw_data, which has 36 columns. Key columns include Commit Time, Historical Balance (T), Historical Balance ($), Running Balance (T), Running Balance ($), Balance State and Unit Price, where T marks token units. Commit Time ties each row to the commit snapshot it came from.